For appointment-based video sessions built on the Zoom Video SDK in Flutter, each appointment gets its own session token, and the backend is what issues it. Audio and video stay under the app's control, governed by strict flows for permission and consent. In the Flutter guide of the partner-built Zoom plugin (`partner-built/zoom-plugin` in `anthropics/knowledge-work-plugins`), this pattern is titled "Telehealth or support session app".